**Q: I asked Claude for a different project and now there are two boards from my task tracker in the chat. I expected the first one to just refresh. Which do I use?**

Use the newest one. When you ask Claude to show something else from an interactive connector, which is a connector that displays its service's app inside the conversation, Claude can add a new copy of that app. The earlier copy isn't removed. It remains at its original spot in the conversation, and what it shows can be out of date.

Seeing two copies is therefore expected behavior. Asking Claude is the way to bring up a different project, and after you do, continue your work in the most recent copy instead of scrolling back to the older one.